Picture a project made of a reviewer agent, a skill, an environment, a memory store, and a nightly deployment. There is no need to name each file on the command line to bring the Claude API in line with them. A single run covers the directory and leaves `claude-lock.json`, the lockfile, with an entry for each of the project's files. With `ant` CLI 1.30.0 or later, that run is:

```bash
ant apply .
```